**Q: I assumed a 200 on my plugin upload meant it had been scanned and came out clean. True?**

A 200 doesn't tell you that; the `content_scan` field holds the scan information. Create Plugin Version (`POST /v1/organizations/plugins/{plugin_id}/versions`) in the Claude Enterprise Plugins API returns that field with the stored version, and this excerpt comes from an example HTTP 200 response:

```json
"content_scan": {
  "assessment": "warn",
  "reason": "credential_exposure",
  "status": "completed"
}
```

Here the scan's `status` is `completed`, its `assessment` is `warn`, and the `reason` is `credential_exposure`, all on a successful upload. The field can also be null, which means the version has not been scanned.